**I'm new to the Claude API and I'm looking at the List Academy Enrollments endpoint. I assumed each enrollment is a summary of one person's progress across all their Claude Academy courses. Have I got that right?**

No, an enrollment is narrower than that. Each Academy Enrollment shows one organization member's progress in one Claude Academy course, so it concerns a single member and a single course. It is not a summary across courses.

The records come from List Academy Enrollments, an endpoint in the beta organization section of the Claude API reference, which lists the Academy Enrollments of the organization's members:

```
GET /v1/organizations/academy/enrollments
```